**I'm about to start putting Claude Desktop SSH links in our runbooks. What should I tell people to look at when they click one?**

Give them two checkpoints. Before confirming, they should check the host and the folder. Before sending, they should check the prompt and the selected environment.

The reason is that anyone can write a `claude://code/new` link, which opens Claude Desktop's new-session page for an SSH host. Desktop asks for confirmation before it selects the connection, and it fills in the link's prompt without sending it, so the user makes both decisions. The prompt check matters because a leading `/` can make the prefilled text a command that runs once sent. Your readers need Claude Desktop v2.110.0 or later for SSH links.